Claude Code's built-in safety check for Auto mode ends for all organizations on February 16, 2027, and no setting brings it back afterward. That includes **Server-side Auto mode checks** (`inferenceGatewayAutoModeServerChecks`), which until then can be turned off to have the built-in check review actions in place of the model provider. After the end date, Claude Desktop users on an LLM gateway can see approval requests and refusals for actions that need a review even on devices where that setting is off.